# Worked Example: Saving and Testing a Notion Connector in Claude Tag

Priya administers Claude Tag for her organization. Her Notion internal integration already exists, and the team handbook is shared with it. What remains is to add the connector, the connection that lets Claude reach Notion, and to prove that it works.

She opens **Organization settings**, goes to **Claude Tag**, and chooses **Claude's connectors**. There she clicks **Add**, picks **Notion** and fills in the connect form.

Her form shows a box offering to include the Notion plugin, which tells Claude how to call Notion's API. She leaves it selected. Had the form made no such offer, she would have added the Notion plugin herself on the **Skills and plugins** tab of the Claude Tag settings.

This is the organization's first Notion credential on that tab, so saving it switches Notion on in every workspace and channel. Priya wants that reach, and she clicks **Connect** to save the connector.

For the test, she needs a channel where the connector is on and a new thread. She starts one in the team's general channel and writes:

```text
@Claude what can you access from this channel?
```

Claude replies with a list of what it can access from that channel. Priya looks for one entry: Notion appears in the list once the connector is live. She finds it there and tells the team that they can begin asking Claude about the handbook.